Take an MCP tunnel in Claude Enterprise that runs on three Docker Compose hosts: one first host and two added hosts. After setup adds a new certificate authority (CA) and you switch to it on the first host, both added hosts still need the new server certificate. Don't run setup on them, because it can add a second CA to the tunnel and replace that host's certificate. Copy the new certificate from the first host to each added host. Research preview tunnels follow this from release 3.0.0.